An admin panel for a chain of coworking spaces lists employees' Claude Enterprise sessions with a state badge on each row. For every laptop session the badge is blank, and for cloud sessions the workspace column is empty.

The two Compliance API session families provide different metadata. Local sessions, which run on users' machines, provide the owner (`user.id` and email address), organization, workspace, `product_surface`, `created_at` and `updated_at`, from the list and retrieve endpoints. They carry no `status`. Remote sessions, which run in the cloud, provide owner, organization, status, timestamps, `product_surface` and `scheduled_task_id`, from the list endpoint.

The panel should show the badge and the scheduled-task link only on remote rows and the workspace only on local rows. Owner, organization and `product_surface` work as shared columns.